**Answering a helper agent's request**

Ravi's research session uses a lead agent and several subagents. Tool requests from the subagents turn up in the main stream, so he built a lookup table to address each reply to the right helper.

Claude Managed Agents (beta) makes that table unnecessary. When `session_thread_id` is set on an `agent.custom_tool_use` or `agent.mcp_tool_use` event, the event was cross-posted from a subagent's thread onto the primary thread's stream. On a thread's own events the field is empty.

The value is informational only, and clients do not send it back. The server routes replies by the id of the call:

- `user.custom_tool_result` is routed by `custom_tool_use_id`.
- `user.tool_confirmation` is routed by `tool_use_id`.

Ravi can keep `session_thread_id` to label requests in his interface, and reply to a subagent's call using only the event id.